A Claude Managed Agents session transcript stays stored until the developer deletes it, since sessions are stateful resources. For zero data retention, abbreviated ZDR, the status of Managed Agents skills (beta, reusable filesystem-based resources that add domain expertise to an agent) is "not eligible." Self-hosted Managed Agents under Legacy ZDR are the only case excluded from that status.